"Ship your first Managed Agent" was a workshop held at Code w/ Claude 2026 San Francisco, Anthropic's developer conference. It took place in San Francisco, USA, on May 7, 2026, and ran for 45 minutes, from 11:00AM to 11:45AM. Gagan Bhat of Anthropic led the session, which covered building an agent on Anthropic's Managed Agents platform.